# Decision guide: `"drop_block"`, manual removal, or a fix

On the Claude API, a replayed `thinking` block fails the preserved-thinking prefix check when the conversation before it has changed. The setting `thinking.block_binding.prefix_mismatch_behavior`, sent with the beta `thinking-binding-controls-2026-08-01`, can be `"drop_block"`, which discards the block so that the request succeeds.

**Know the price first.** Dropping leaves the edit in place. The Claude model serving the request can spend more output tokens redoing reasoning it can no longer read, and pays that on every turn if something changes on every turn. The prompt cache is invalidated from the first dropped block onward. Output quality and latency can be affected too.

| Situation | Choice |
|---|---|
| You are measuring, or a fix is in progress | `"drop_block"`, recorded as a stopgap |
| Your code summarizes or cuts older turns | Remove the kept turns' thinking, or send `"drop_block"` as a planned drop |
| Your code keeps making the same change | Fix the edit; do not hide it behind `"drop_block"` |
| The setting cannot be sent, or thinking is off | Remove the invalid thinking by hand |
| You removed a secret, personal data or injected text | Remove by hand, because `"drop_block"` leaves that thinking in the stored history |

**Compaction.** Keep-tail and background schemes cannot be made append-only on the client without the `compact-2026-09-04` beta for on-demand compaction.

**Manual removal.** Strip the block that the error names and all `thinking` and `redacted_thinking` blocks after it, then keep them out. When the history contains `role: "system"` messages or two consecutive messages of one role, strip every block of both types.

**Before relying on `"drop_block"`.** Evaluate it on your own workload, and track per session how many responses have a `prefix_binding_mismatch` entry in `input_transformations`.